`/readyz` is the endpoint that a Kubernetes readiness probe calls on Claude Code's self-hosted Agent Proxy, the proxy that self-hosted runners register through. Use it for readiness only, and don't configure it as a liveness probe. The example Deployment sends an HTTP GET to port 8081, where its health listener runs, and gives the probe a 5-second timeout.

```yaml
readinessProbe:
  httpGet:
    path: /readyz
    port: 8081
  timeoutSeconds: 5
```